Which mailbox will receive Anthropic's notices about setup and service? In Claude Models on Google Cloud (Anthropic managed), it is the same one that Anthropic records with acceptance of the Business Associate Agreement (BAA), a record made if the organization turns on HIPAA readiness. Both uses rely on what you type into the Anthropic setup flow right after clicking **Activate** on the Claude page in the Google Cloud console: the contact email address.